**How far back Claude usage and cost history reaches**

A query can begin at most 456 days ago and no earlier than January 1, 2026. To cover September 2026 exactly, begin at `2026-09-01T00:00:00Z` and end at `2026-10-01T00:00:00Z`, because the start is inclusive and the end is exclusive. These RFC 3339 values, written with a UTC offset, go in `starting_at` and `ending_at` on the Usage and Cost Analytics API, which is in beta.